The QA lead at a game-tools studio uses Claude to click through a level editor. He wants every group of actions to finish with a look at the screen, but he would rather not add code to his test harness that detects a missing screen capture and inserts one.

With the computer use tool on the Claude API (`computer_toolset_20260801`), a prompt is the other route. A batch action is several `tool_use` blocks in a single response, which the application runs in order. Developers can tell Claude in the system prompt to end every batch with a screenshot, with wording such as "End each group of actions with a screenshot."

The harness then answers the closing `screenshot` call with an image as usual. The code-side alternative remains available: attaching a screenshot as an extra `image` block on the last `tool_result` of any batch that lacks one.